The Google Drive connector needs to be connected to Claude only once, from the user's connector settings. From then on, Claude can use Drive in any conversation in which the user turns the connector on. The same connection also lets the user pick particular Drive files and add them to a chat or to a project's knowledge.